**Our script hardcodes `tunnel-connect` when it deletes Secrets from a removed Claude Enterprise MCP tunnel Helm install. Safe?**

Hardcoding can miss a Secret, because a name changes when you replace a connect token or your own certificate authority (CA). List what exists, then name each relevant Secret in the delete command:

```bash
kubectl -n mcp-tunnel get secrets
kubectl -n mcp-tunnel delete secret mcp-tunnel tunnel-connect
```

Look for `mcp-tunnel`, where setup stores the CA and server certificate, and for every Secret you created yourself. Those are `tunnel-connect` for the connect token, `tunnel-setup` for the setup token, `tunnel-ca` for your own CA, and `tunnel-tls` for your own server certificate. Run this with the departing install's cluster context and name, and touch that install only.